**Scheduled Cowork tasks with the laptop shut**

*I'd love to have Claude put together a report on a schedule overnight, but I close my laptop when I leave the office. We're on a Team plan. Will the Cowork task still happen?*

Yes, if it runs as a Cowork session in the cloud. On Team and Enterprise plans, cloud sessions run on Anthropic's infrastructure instead of your machine, so scheduled tasks run when the laptop is closed and no device is online. The work also continues across desktop, web, and mobile.

Local sessions are different, because their work runs on your own computer. Where Chat and Cowork are separate options, cloud sessions depend on the **Cowork in the cloud** switch, which is on by default on Team plans and off by default on Enterprise plans.